**Q: Our website and our connector each have their own callback address. How do I handle both when signing in with Claude?**

The callback address is what the Claude Console calls the redirect URI: the address in your product, or on your connector's authorization server, that the browser returns to after sign-in. Enter one of yours in the **Redirect URI** field when you create the OAuth app. Then add the other on the app's **Settings** tab and click **Save changes**.

Don't create a second app for the second address. Each app receives a different user identifier (`sub`) for the same person, so two apps can lead to two accounts. Signing in with Claude is a beta feature.